When a trial summary looked thinner than expected, a research software engineer wanted to know which files fed into it. The `trial_checklist_condense` prompt in the Clinical Trial Forecast skill (anthropics/life-sciences on GitHub), which condenses one trial's analysis into a document and a card, names two inputs for Claude:

```
analyses/{{nct}}/items/
trials/{{nct}}.json
```

Here `{{nct}}` stands for the trial's NCT id. Claude is told to read every file in the first folder. Each is one JSON per answered item, holding the question, the structured answer, `answer_markdown`, confidence, sources and gaps. The second path is the registry summary, meaning its classification and `index_row`. Since Claude is instructed not to invent facts beyond those files, the engineer's first check is whether the missing detail appears in an item file or the registry summary at all.